**Our dashboard shows a high `num_blocking` on a few laptops. That means our Enterprise Admin Console hook caught a lot of bad edits in Claude Code, right?**

It might not. `num_blocking`, in the `claude_code.hook_execution_complete` telemetry event, also counts a hook that didn't run. With `onFailure` set to `block`, a missing program or a timeout blocks the tool call, and that block is counted. The console delivers the setting but doesn't install the program, so check that it exists on those laptops.

The number may also include other hooks. This event counts every hook for the same event together, including the developer's own hooks unless you set `allowManagedHooksOnly`.